**With workload authorization grants on self-hosted Claude Managed Agents, can I just attach the MCP server when I create the session and put my auth settings on that entry?**

No on both counts. For workload authorization grants, the beta feature in which your server trades a signed grant for an OAuth access token per agent, the MCP server has to be declared on the agent itself. A session-level declaration isn't the right place.

The declaration needs the server's toolset and its exact URL, for example `https://mcp.example.com/tickets`. Leave the `auth` field out of it entirely. The credential side is handled separately, through a `wag` credential that you add to a vault.